# Worked example: debugging a container entry before using it in Claude Desktop

Maya wants a Claude Desktop SSH session inside the Docker container `devbox`, which runs on `build.example.com` and publishes no SSH port. Her `~/.ssh/config` has an entry whose `ProxyCommand` starts an SSH server in the container on each connection:

```text
Host devbox-container
  User dev
  ProxyCommand ssh build.example.com docker exec -i devbox /usr/sbin/sshd -i
```

**First attempt.** In a terminal on her computer, `ssh devbox-container` prints `Bad packet length`. That message, like `Cannot execute command-line and remote command.`, means her entry for `build.example.com` still sets `RemoteCommand` or `RequestTTY`. She removes both, and `ssh build.example.com` now opens a shell on the machine, not in the container.

**Second attempt.** Now `ssh` reports `Connection closed by UNKNOWN port 65535`. To check the container's SSH server setup, she runs this in the same terminal:

```bash
ssh build.example.com docker exec devbox /usr/sbin/sshd -t
```

It prints `Missing privilege separation directory: /run/sshd`, so she creates that folder in the container.

**Third attempt.** The port 65535 message returns, and the test prints `no hostkeys available`. The container does have host keys, so she adds `-u root` after `exec` in the test command and in the entry:

```text
  ProxyCommand ssh build.example.com docker exec -u root -i devbox /usr/sbin/sshd -i
```

**Result.** `ssh devbox-container` opens a shell in the container without a prompt. Maya enters `devbox-container` in Desktop's **SSH host** field.